# Support thread: "Our agent lost its MCP tools"

**Developer:** Every Messages API call from our Python service now fails with the error code `organization_mcp_servers_disabled`. The calls all set `mcp_servers`.

**Platform engineer:** That parameter uses the MCP connector, the beta feature through which the API reaches remote Model Context Protocol (MCP) servers for you. The code means an organization admin turned off **Allow access to the MCP connector**. That switch exists only on the Claude API, Claude Platform on AWS, and Claude Models on Google Cloud (Anthropic managed).

**Developer:** Can we still use MCP tools?

**Platform engineer:** Yes. The setting doesn't touch an MCP client that you run yourself. Use the SDK's client-side MCP helpers, installed with `pip install "anthropic[mcp]"` (Python 3.10 or later). This version talks to a stdio server:

```python
import asyncio

from anthropic import AsyncAnthropic
from anthropic.lib.tools.mcp import async_mcp_tool
from mcp import ClientSession
from mcp.client.stdio import StdioServerParameters, stdio_client

client = AsyncAnthropic()


async def main() -> None:
    server_params = StdioServerParameters(command="mcp-server")
    async with stdio_client(server_params) as (read, write):
        async with ClientSession(read, write) as mcp_client:
            await mcp_client.initialize()
            tools_result = await mcp_client.list_tools()
            runner = client.beta.messages.tool_runner(
                model="claude-opus-5-6",
                max_tokens=1024,
                messages=[{"role": "user", "content": "List the open bugs."}],
                tools=[async_mcp_tool(tool, mcp_client) for tool in tools_result.tools],
            )
            final_message = await runner.until_done()
            print(final_message)


asyncio.run(main())
```

**Developer:** Where do I write the code that executes each tool call?

**Platform engineer:** You don't need to. `async_mcp_tool` converts one MCP tool per call into a Claude API tool, and the tool runner, `client.beta.messages.tool_runner()`, handles execution automatically. The request has no `mcp_servers` parameter, so that error code doesn't apply to it.